**We run Claude Desktop with Bedrock. Can I tell the app where the AWS CLI lives?**

You can, with the managed configuration key `inferenceBedrockAwsCliPath`. It is a string that sets the AWS CLI path, and Claude Desktop v1.13576.0 (2026-06-16) was the release that added it.

For MDM deployment by plist or registry, use that name as written. The JSON form, used for local-file or bootstrap remote configuration, nests the value two levels down: `awsCliPath` inside `awsEnv` inside `inference`. Put your path where the placeholder is:

```json
{
  "inference": {
    "awsEnv": {
      "awsCliPath": "<string>"
    }
  }
}
```